"This credential was added for one place only" is a message from **Assign access**, the part of a Claude Tag connector's page that lists the Slack workspaces and channels where Claude can use the connector. When a credential is refused with this message, it stays where it is. To use the same service in another workspace or channel, connect the service again at that place, starting from the place's own page on the **Channels** tab under **Claude's access**.